The `observation_template` for social studies in Anthropic's `k12-lesson-plan-creation` skill (repository anthropics/k12-teacher-skills) follows the layout described in `references/math.md`. Its `fill_table` uses these headers:

```
[Student, Evidence of thinking, Instructional move]
```

Alongside the documents, the skill tells Claude to note briefly which source collection or collections likely have the recommended sources, and to raise any coherence flag about assumed prior knowledge.